Moving to one credential per customer later on depends on something you save at link time. In Linked billing (beta, Claude Platform OAuth), an integration can run on its operator service account and never touch the secrets that came back when a customer linked. Separate per-customer credentials need those secrets, however, and the code exchange doesn't return them twice. The values to keep are the customer's OAuth tokens: `access_token` and, if you asked for `offline_access`, `refresh_token`.